**Choosing how much hosting work to delegate**

How many of a Claude Agent SDK deployment's four jobs (spawn, route, lifecycle, persist) do you want to hand off? The Claude Cookbook's May 22, 2026 hosting guide maps each answer to a tier while keeping the same agent container throughout. Delegating none and doing everything manually is Docker. Handing off only the starting of containers and their lifecycle is Modal. Delegating every job means Kubernetes together with a small gateway.